Transcripts from Claude Managed Agents sessions stay stored until someone deletes them, since a session is a stateful resource. This includes sessions launched on a cron schedule by a scheduled deployment (beta). The retention arrangement known as ZDR, short for zero data retention, does not cover scheduled deployments, unless the case is self-hosted Managed Agents under Legacy ZDR.